The Data retention page in the Claude Console holds the **Encryption keys** section, which Claude Platform uses to manage customer-managed encryption keys (CMEK) such as a Google Cloud KMS key. Its direct address is platform.claude.com/data-controls/retention#encryption-keys. The section may not show when the page opens. In that case, open the dropdown menu at the top of the page and select **Organization**. From this section you add a key and then verify it.